**The deny decision for a custom tool call**

Deny is the server's permission decision under which the client does not run a Managed Agents custom tool. It applies to tools configured under `tools.custom` in the `anthropic_beta_agent` resource of the Anthropic Terraform provider. On deny, the server closes the call with an error result itself. Any result that the client sends for that id has no effect, and the agent continues.